**Code review question: is `expiresInSeconds` the same as scheduling a delete?** *A teammate's Java pull request sets `.expiresInSeconds(86400L)` on a Claude Files API upload, with a comment saying the data is guaranteed gone after a day. Is that comment accurate?*

The comment overstates it. In the Claude Java SDK, `expiresInSeconds` on `FileUploadParams` sets when an uploaded file expires, and after that point a message referencing the file fails. Expiry isn't a guaranteed-deletion control, though, so the promise that the data is gone doesn't follow from that line of code.

Ask your teammate to reword the comment, and read the File expiration topic in Anthropic's Files documentation before anyone relies on expiry for data handling. The Files API itself is out of beta: `client.files()` takes no beta header on SDK 2.56.0 or later.